**Q: I sometimes @-mention my Claude Code agent and sometimes start the whole session as that agent with `--agent`. Do the hooks in its file work both ways?**

Yes. Frontmatter hooks, the ones defined at the top of the agent's markdown file, fire in both situations:

- The agent is spawned as a subagent, through the Agent tool or an @-mention.
- The agent runs as the main session, via `--agent` or the `agent` setting.

In the main-session case, the frontmatter hooks run alongside any hooks defined in `settings.json`, so both sets are active. One condition applies to project-level agents: their frontmatter hooks run only after you accept the workspace trust dialog for the folder that contains the agent file.